**Why can't my teammate see my session?**

*I started a session from a script against our self-hosted Claude Managed Agents server. My colleague opened the browser console and it isn't listed for her. Also, how do I watch it myself?*

If your script authenticated with the server API key, the session shows up in the server's console for administrators only, which explains its absence if she isn't one.

You have two ways to watch. In a browser, open the console on your server, choose **Sessions**, and pick the session. In a terminal pointed at the server, give the session's ID to the `ant` CLI:

```bash
ant beta:sessions connect sesn_011CZkZAtmR3yMPDzynEDxu7
```

Either view displays the session's status.